`previous_fix_held` is a boolean-or-null field in the claude-for-manufacturing plugin's quality register record. The contract's worked example, sample data showing the row for `NCR-2026-0141` after `ncr-writeup` and then `root-cause-capa` have run, illustrates its null case:

```yaml
recurrence: first_occurrence
prior_ncr_refs: []
previous_fix_held: null
```

The value is null because there was no prior record, so there is no fix that could have held. The contract states that this is not the same as `true`.